An auction house generates lot descriptions through the Claude API, and its developer is closing the ticket for a cost-cutting project. His draft summary quotes the best eval score he saw while choosing the model, then the best from the prompt rounds, then the best from the effort tests.

Those are selection scores. Each choice was made on the data that picked it, so three such choices in a row overstate the combined win. In an eval-driven cost-reduction search, the number to report comes from the last run, the joint confirm. That run tests the full (model, prompt, effort) configuration as one unit. It re-samples effort at n>=3 around the chosen point, uses held-out cases if any exist, and is pre-registered: its quality, cost and mechanism gates are written down before it fires. The developer should run it and put its result in the ticket.